**Q: Valid entry shapes for `predefined_agents` in Claude Managed Agents? Same for workflows?**

There are four, and they're accepted under both `subagents` and `workflows` in the `multiagent` block:

- `{"type": "agent", "id": agent.id}` points to an agent you created earlier.
- `{"type": "agent", "id": agent.id, "version": agent.version}` fixes the reference to one specific version.
- `agent.id` as a plain string is shorthand for the first form.
- `{"type": "self"}` lists the agent being defined, so copies of it can take on work.

Forms can be mixed in one list, as in `["agent_01J8XkN5uT3vHpLqRfWdY2", {"type": "self"}]`. These lists are part of the `multiagent_20261001` type in Claude Managed Agents (beta), a type that is unavailable on Amazon Bedrock.